A developer at a film-location scouting service has the ID of one Amazon S3 storage connection and wants a few lines of Python that print its current state during deployment.

The connection is a storage destination for Enterprise Frontier Safeguards (EFS) customer-owned storage, which is in beta. The Python SDK fetches a single destination through the Admin API:

```python
client = anthropic.Anthropic()

storage = client.beta.organization.external_storage.retrieve(
    "estrg_01SDCCSbTxrXDpWc1phhtcfK"
)

print(f"status: {storage.status.type}")
```

He replaces the example ID with his own. The call authenticates with the same credentials used to set up customer-owned storage. The printed `status.type` is one of `pending_configuration`, `available`, `active`, or `draining`, which tells where the bucket is in its lifecycle. That value doesn't establish that the bucket is working; to notice a failure, he watches for new objects under `slab/` or `safeguards-data/slab/` while requests are sent.